# Prompt review: asking Claude for a well-designed app

**Draft prompt to Claude:** "Make me a bucket list app."

**Review.** The draft names a tool and says nothing about how it should look. For sophisticated designs, Claude's results improve dramatically when the request gives direction about the aesthetic. The example prompt in Claude Academy's bucket list use case is a good model for a rewrite, because it covers four things that this draft omits.

1. *Concept.* It asks for a bucket list builder that feels like browsing a high-end boutique, with life experiences in place of products.
2. *Design standard.* It says the app "needs to look like a world-class iOS app," with typography, spacing and hierarchy that feel curated.
3. *Required features.* It lists experiences by category, saving to "My List," toggling between browsing and saved items, and satisfying interactions when selecting.
4. *Content.* It tells Claude to populate the app with beautiful life experiences to browse, plus some fun surprises.

**Result of the fuller prompt.** Claude returned a clickable, browsable application styled to that standard, with generous whitespace and a neutral palette (#1C1C1E, #8E8E93, #F2F2F7). It offered category filters, a Browse/My List switch, cards displaying timeframe and relative cost, and a saved count that kept itself current.

**If the look is hard to put into words.** Upload a screenshot of an app you admire and write "Make it feel like this." A picture gives Claude more to work from than an aesthetic described from scratch.